A logistics company has Claude working in its dispatch channel in Slack, and a rule already lets Claude reach a shipment-tracking service. The developer who maintains the rule needs to adjust which requests get through. Her audit spreadsheet refers to the rule by its ID, so she would like to avoid deleting and recreating it.

The Claude Tag API, in beta for Claude Enterprise organizations only, lets her edit the rule in place. The rule is a domain entry in a Claude Tag Bundle: it allows or blocks Claude's network requests to the hosts that it names. Updating the entry changes which requests it matches. She sends only the fields that need to change, because any field she omits retains its current value. The entry also keeps its ID, so the spreadsheet stays correct. In the Python SDK, the method is `client.beta.organization.claude_tag.bundles.domains.update`.